**I assumed Remove this scope would kick Claude Tag out of the channel. It's still replying. What did I actually do?**

You deleted the channel's data, which doesn't necessarily silence Claude. Choosing **Remove this scope** from the **⋯** menu on a channel's page, where the menu lists it, deletes that channel's sessions, memory, routines, and published artifacts.

Claude keeps answering with the access it inherits from the Slack workspace in two cases: the workspace's own setting is on, or the workspace has no setting of its own and the **Slack** page's setting is on. To stop it answering in those cases, run this in the channel first, then remove the scope:

```
/remove @Claude
```